Sam, a bootcamp graduate on Claude Pro, has started contributing to a large monorepo and now runs out of Claude Code usage several times a week. A deadline is two days away.

A Pro subscriber who reaches a usage limit in Claude Code has four choices:

- Upgrade to Max. This fits someone who hits limits consistently and needs more capacity for larger repositories, as Sam does.
- Enable usage credits, which allow continued use on the Pro plan after the five-hour session limit or the weekly limit is reached.
- Switch to a Claude Console account and buy API usage credits, an option aimed at intensive coding sprints. That usage is billed at standard API rates, separate from Pro pricing.
- Wait until the limits reset.

For the deadline, usage credits or Console API credits keep Sam working. For the recurring pattern, Max is the option to consider.